**In-app Workforce Identity sign-in needs the terminal redirect URI first**

In-app Workforce Identity sign-in, shown as **Vertex AI** with **Workforce Identity** on the Enterprise Admin Console's **Connection** page, signs developers in from Claude Code 2.1.345. If the sign-in flow isn't `broker`, the admin must register the terminal's redirect URI at the identity provider before developers use that version or a later one. Without the registration, `/login` ends on the identity provider's error page, and developers who are signed in to the organization can't send prompts.